**Zoom Probe SDK settings compared by where their values come from**

Zoom's Probe SDK needs no Zoom Marketplace credentials for core diagnostics, and the SDK itself requires no `.env` keys. That is the position of the probe-sdk skill's environment-variables reference in the partner-built Zoom plugin for Claude (GitHub repository anthropics/knowledge-work-plugins). The optional keys that it describes differ in what they control and in where a developer finds the value.

| Key | What it controls | Where the value comes from |
|---|---|---|
| `PROBE_JS_URL` | Override URL for the probe runtime JS | Your app or infrastructure, or empty for defaults |
| `PROBE_WASM_URL` | Override URL for the probe runtime WASM loader | Your app or infrastructure, or empty for defaults |
| `PROBE_DOMAIN` | Domain target for diagnostic probes | Usually `zoom.us` or your approved diagnostic domain |
| `PROBE_DURATION_MS` | Probe duration in milliseconds | Your product policy |
| `PROBE_CONNECT_TIMEOUT_MS` | Probe connect timeout in milliseconds | Your product policy |

The two URL keys follow one pattern: each points to a file that the developer hosts, and each falls back to the defaults when left empty. `PROBE_DOMAIN` is different in kind, since it names the domain that the probes target rather than a runtime file.

Both timing keys are measured in milliseconds and are left to the developer's product policy. They differ in one detail. For `PROBE_DURATION_MS`, the reference adds that the defaults align with SDK guidance, and it attaches no such remark to `PROBE_CONNECT_TIMEOUT_MS`.